**My script pages through a service account's workspaces and died partway with a 400. Should it retry the same cursor after a delay?**

Start over from the first page instead. On the Claude API's beta List Workspaces For Service Account endpoint, `GET /v1/organizations/service_accounts/{service_account_id}/workspaces`, a `page` cursor that does not match an active membership returns a 400 invalid-request error. The way to recover is to restart pagination: send the request without `page`, then follow the fresh `next_page` values. A cursor ends up unmatched after the membership is removed, the workspace is deleted, or the service account is archived. In the archived case, the restarted request returns an empty list.